# Worked Example: Locating and Ticking a Checkbox with `find` and `form_input`

Two actions of the browser toolset in the Claude Messages API work together to change a form: `find` locates an element, and `form_input` sets its value. Suppose a page has a newsletter checkbox that should be ticked.

**Step 1: describe the element.** The `find` action looks for elements matching a natural-language description, such as "search bar" or "add to cart button". Its input type, `BrowserFindInput`, requires a `query` string that describes the element or elements to find, and accepts an optional `tab_id` (string or null).

```json
{ "query": "newsletter checkbox" }
```

The action returns up to 20 matches, each with an element reference, which is a string such as "ref_7" that identifies an element on the page.

**Step 2: set the value.** Assume that the checkbox came back as "ref_7". The `form_input` action sets the value of a form element: an input, textarea, select or checkbox. Its `BrowserFormInputInput` has a `target`, a `value` and an optional `tab_id`.

```json
{
  "target": { "type": "ref", "ref": "ref_7" },
  "value": true
}
```

The `target` is a `BrowserRefTarget`, made of `type: "ref"` and a `ref` string from a prior `read_page` or `find` result. The `value` is a `BrowserFormInputValue`, which may be a string, a number or a boolean. A checkbox takes a boolean, as shown here, while a select takes an option value or text.

**A limit to watch.** The reference "ref_7" is scoped to the tab that produced it. It becomes stale after navigation or a major re-render of the page.